# Pairing conversation: why did the second run cost more?

*Two engineers compare runs of the same agent on Claude Managed Agents (beta).*

**Tomás:** Monday's run and today's used the same agent, but today's cost more. Should I write a script to dig in?

**Wen:** Not yet. You're an Admin, so the session viewer in the Claude Console is open to you, as it is to Developers. It shows what the agent did with no code at all. Open the Inspector, the resizable panel on the side, and pick Session from the five tabs.

**Tomás:** I see details, metadata and cumulative cost over time. There's no budget information.

**Wen:** Spend against a budget appears only when the session has one. If you set one later, remember the amount is in cents, so "500" means $5.

**Tomás:** One difference: today I left ten minutes between my messages. On Monday I sent them back to back.

**Wen:** That's worth checking. Prompt cache entries use a 5-minute TTL, or time to live, by default. Turns that follow each other inside that window benefit from cache reads, and those reduce per-token cost. How much depends on the model, because cache-read prices differ.

**Tomás:** How would I confirm it?

**Wen:** Compare the `usage` totals on both session objects, since they show what the work consumed. Your service is in Go, so the field is `Usage`, the same as in C#. Look at the tokens read from cache.

**Tomás:** And if we want turns, model requests and tool uses in our observability platform?

**Wen:** Then we set up OpenTelemetry tracing.